**Shouldn't Claude read through a helper script before it runs it? I assumed the webapp-testing skill would want that.**

The webapp-testing skill in Anthropic's anthropics/skills repository asks for the opposite. It tells Claude to run bundled scripts such as `scripts/with_server.py` with `--help` first to see their usage, and then to call them directly as black boxes.

Reading a script's code is allowed only after Claude has tried running the script and found that a customized solution is absolutely necessary. The stated reason is size: these scripts can be very large, and loading them would pollute Claude's context window, the text it has in view while working. In the skill's words, "They exist to be called directly as black-box scripts rather than ingested into your context window."